**How do I get Claude Code telemetry flowing through Claude apps gateway to our collector, and what exactly arrives?**

The gateway acts as an authenticated relay for OTLP, the OpenTelemetry protocol. Set two keys in its configuration: `telemetry.forward_to`, which lists your destinations, and `listen.public_url`. With both set, Claude apps gateway pushes the OTEL exporter settings to connected Claude Code clients and forwards their OTLP traffic verbatim to each destination you list.

By default, a destination receives metrics only. Sending logs and traces as well takes additional `telemetry` configuration. Expect each interactive client to show a security approval dialog for the pushed settings.